A travel startup in Lisbon keeps its books in euros and is building an itinerary-planning agent. The developer wants each planning run to have a spending limit, and he needs to know what shape that setting takes and whether he can state it in euros.

In Claude Managed Agents, a beta feature of Claude Platform, the setting is the `budget` object passed when a session (one running instance of an agent) is created. It has a `type`, which is always `limit`, and a `max_list_cost` object holding an `amount` and a `currency`. `USD` is currently the only supported currency, so he has to express his euro target in US terms. The amount is a string of whole US cents.

With the Python SDK, a $2 cap looks like this:

```python
session = client.beta.sessions.create(
    agent=agent.id,
    environment_id=environment.id,
    budget={
        "type": "limit",
        "max_list_cost": {"amount": "200", "currency": "USD"},
    },
)
```